One trigger for `url_not_allowed` in the Claude API's web fetch tool is a URL that appears to contain a credential, such as an API key or a password. The tool makes an exception when that credential is also present in the system prompt or in the text of a user message. A credential whose only appearance is in a tool result does not qualify for the exception. To fetch such a URL, put it in a user message.